Use it, continue, retry, or switch models: an application picks among these four moves each time the Claude Messages API returns a response. A naturally completed answer (`end_turn`) can be used. A tool call (`tool_use`) means the conversation goes on once the tool's result is returned, and a declined request (`refusal`) is retried on a fallback model. Requests that enable Resumable Messages (beta) follow that feature's own steps for those last two cases. All of these values come from one response field, `stop_reason`, which is why calling code should check it.